`@Claude !restart` is the last resort for getting a running Claude Tag thread to use a newly connected authorization server, the OAuth 2.0 server that issues access tokens for your APIs. Sent in that thread, it makes Claude continue from a fresh session with the organization's current configuration.

```text
@Claude !restart
```

Try a simpler step first: ask Claude to use the API and name its host. New threads need neither step, because they pick up the connection on their own.